**A conversation between two engineers about a cost-tuning change**

Priya was tuning a support agent on Claude Sonnet 5.6 through the Claude API. The agent sends Claude's thinking blocks back each turn, so every request gets a prefix check: the API verifies that the content before each thinking block still matches what it was when Claude produced the block.

"I want to lower `effort` and `max_tokens` on follow-up turns," she said. "Will that break the thinking?"

"No," Tomas answered. "Only `system`, `tools` and messages are compared. Parameters like `model`, `effort`, `max_tokens`, `tool_choice`, `metadata` and `thinking.display` can change freely as far as the check goes."

"I'm also moving our cache breakpoint each turn."

"Fine too. A `cache_control` marker says where to cache. It isn't something Claude reads, so it doesn't count."

"Last one: shortening the system prompt for conversations already in progress."

"That counts. The existing thinking fails the check, and by default Claude Sonnet 5.6 returns a 400 error."

"Could I use `"drop_block"`?"

"You can set `thinking.block_binding.prefix_mismatch_behavior` to `"drop_block"` under the beta header `thinking-binding-controls-2026-08-01`. The API removes the invalid blocks and the request succeeds. Those blocks aren't billed, but dropping them can still cost more, so it isn't meant for hiding errors across all conversations."

"One request with it, and the conversation is clean?"

"No. The setting governs only the request carrying it. While the shorter prompt is in place, the same blocks are invalid every time you send them again."

Priya applied the shorter prompt to new conversations only.